**Phrasebook: from human gestures to browser use calls**

A manual test script for a web spreadsheet describes what a person's hands do. This table translates such steps into members of the Claude API's browser use tool (`browser_toolset_20260801`), which your executor code runs in your browser. A `CoordinateTarget` is a viewport position, a `RefTarget` is an element reference, and a `Target` is either one.

| Gesture | Member | Input to note |
| --- | --- | --- |
| Shift-click a row | `left_click` | `modifiers` set to `"shift"` |
| Rest the pointer on a header | `hover` | `Target`, no click |
| Roll the wheel sideways | `scroll` | `CoordinateTarget`, `scroll_direction` of `"right"` |
| Bring a known cell into view | `scroll_to` | `RefTarget` |
| Enter a cell label | `type` | literal `text` |
| Select all | `key` | `"ctrl+a"` |
| Delete two characters | `key` | `"Backspace Backspace"` |
| Confirm the edit | `key` | `"Enter"` |
| Keep a key down | `hold_key` | `text` and `duration` in seconds |

The `modifiers` chord also exists on `right_click`, `middle_click`, `double_click`, and `triple_click`, and it can combine keys, as in `"ctrl+shift"`. All five click members aim at a coordinate or an element. `hover` lacks `modifiers`.

The other values of `scroll_direction` are `"up"`, `"down"`, and `"left"`, and `scroll_to` takes no direction at all.

Within the `text` of `key`, a plus sign forms a chord, spaces form a sequence, and a single name presses one key. The same input name changes meaning across members. Sending `"Enter"` to `type` writes five letters at the current focus, while `key` and `hold_key` treat it as a key name. In `javascript_exec`, which is disabled by default, `text` is JavaScript code.